A credit token is what Claude Platform's client-side fallback middleware needs in order to continue during a stream. The middleware, a beta SDK feature, retries refused requests on the fallback models that a developer lists. Some refusals come without a credit token, and a stream can then end in a refusal while models remain unused on the list. Two fixes exist: send the request again without streaming, or handle the refusal in your own code.